**Should the answers in my MCP server eval be IDs, or something a person can actually read?**

Mostly something a person can read. The MCP Server Evaluation Guide, part of the mcp-builder skill in Anthropic's anthropics/skills repository, says evaluation answers should generally prefer human-readable formats. Its examples are names, first names, last names, datetimes, file names, message strings, URLs, yes/no, true/false and multiple-choice letters a/b/c/d. Opaque IDs are not banned: the guide calls them acceptable. It does insist, though, that the "VAST MAJORITY" of answers be human-readable, so an evaluation made up largely of raw identifiers would fall short of the guidance even if every one of those IDs were correct.